Reaching Claude through a cloud platform from Rust means enabling a non-default feature of Anthropic's public beta `anthropic` crate. Amazon Bedrock's clients in `platforms` need `bedrock`, whereas Claude Platform on AWS (`platforms::aws`) needs `aws`. Claude in Microsoft Foundry (`platforms::foundry`) needs `foundry`. Vertex AI (`platforms::vertex`) uses `vertex`, and Claude Models on Google Cloud (`platforms::google_cloud`) uses `google-cloud`. A program that provides access tokens itself can go without the google-cloud-auth crate by choosing `vertex-no-google-auth` or `google-cloud-no-google-auth`.

```sh
cargo add anthropic --features bedrock
```